Append-only history is what keeps a cached Claude API conversation stable: new entries go at the end, and what was already sent is resent unchanged. Assistant `content` and tool results in particular should be echoed back verbatim, because re-serializing them differently changes an earlier entry. Truncating, editing, reordering or removing past messages breaks the rule too. If model, system and tools are all unchanged and the fault lies in the history, cache diagnostics gives the `cache_miss_reason` type `messages_changed`.